The festival lineup is embargoed until an exact minute, and Darnell, who handles publicity for the event, wants the reveal on several networks at once. Under the main announcement he also wants a series of replies, each with a photo of a different band.

Three posting features of the Postiz plugin for Claude Code match this plan. Multi-platform posting sends content to several networks with a single command. Threaded posts carry follow-up comments, and per-comment media means that each comment can have its own attachment, such as one band photo per reply. Scheduled publishing uses precise timestamps, which fixes the moment of release.

After setting the `POSTIZ_API_KEY` environment variable, Darnell can begin from the example prompt "Create a multi-platform campaign with a main post and follow-up comments". Postiz, made by Nevo David, supports 28+ platforms, including X, Instagram and Facebook.